Mend AppSec MCP is a listing in the Claude marketplace. It brings application security (AppSec) intelligence from Mend.io directly into Claude. The listing names two audiences for it. Developers use it to help secure software as they build, and security teams use it to understand risk across the organization and to act on that risk.